**`label_id` and `entra_tenant_id` in the Claude Compliance API**

`label_id` and `entra_tenant_id` are required string fields on the `org_purview_sensitivity_label_updated` activity, which the Claude Compliance API (`GET /v1/compliance/activities`) records when a Microsoft Purview sensitivity label joins or leaves the organization's list of blocked labels. `label_id` is the ID of the sensitivity label in Microsoft Purview. `entra_tenant_id` is the directory (tenant) ID of the Microsoft Entra tenant that the label belongs to.